Kenji administers developer tooling at a university research lab. Before approving an add-on for the lab's programmers, he records every tool it exposes, including the ones that do no scanning. He has already noted six and wants to know what remains.

The Snyk Security plugin in the Claude marketplace lists eleven tools in total. Six relate to scanning and bills of materials: `snyk_code_scan`, `snyk_sca_scan`, `snyk_iac_scan`, `snyk_container_scan`, `snyk_sbom_scan` and `snyk_aibom`. The other five are:

```
snyk_version
snyk_auth
snyk_logout
snyk_trust
snyk_send_feedback
```

Adding these five to the six he already has brings Kenji's record to the full eleven. In the listing's own order, `snyk_version`, `snyk_auth`, `snyk_logout` and `snyk_trust` come first, the six scanning and bill-of-materials tools follow, and `snyk_send_feedback` comes last.